If a project's state already lives in files on disk, a Claude agent can work out where things stand by reading them. The latest Claude models (Claude 4.6 and later among them) do this kind of filesystem discovery extremely effectively. That skill is the reason to weigh starting fresh, meaning a brand new context window, against compaction at the moment the context is cleared. A developer who picks the fresh start should give Claude explicit directions for its first moves, for example which files to review.